**Q: Our alerting flagged a `[runner:log]` line ending `was paused or too slow`. I assume the Claude Code self-hosted runner hung, so should I bounce it?**

Don't restart it. The runner kept running, and the line is about log output. It names a stream, stdout or stderr. Until that stream was read again, the runner discarded all but the stream's newest 256 KiB of lines.

That means whatever reads the stream may have a gap. If you passed `--log-file` when starting the runner, look in that file for the discarded lines. This applies to runners in self-hosted environments, which are in public beta on Team and Enterprise plans.